A travel itinerary assistant routes each turn to whichever model suits it. The developer notices that some handoffs involving Claude Haiku 5.5 seem to forget earlier reasoning, although nothing ever errors.

Direction explains it. Replayed `thinking` blocks survive a move from Claude Haiku 4.5 to Claude Haiku 5.5, and from Claude Haiku 5.5 up to Claude Opus 5.5, Claude Sonnet 5.5, Claude Fable 5.2 or Claude Mythos 5.2.

They are dropped on a move onto Claude Haiku 5.5 from an Opus 5-series model, Claude Sonnet 5.5, or a Fable or Mythos model, and on a move from Claude Haiku 5.5 to a model that doesn't read its blocks. Those requests return 200 whether `prefix_mismatch_behavior` is `"error"` or `"drop_block"`, because that setting governs history edits. With the preserved-thinking beta header on, each lost block is reported as a `thinking_dropped` entry with reason `model_binding_mismatch`, which the router can log.